Cost and running time are not accepted reasons for removing anything from the tau2-bench sweep's list of cells (combinations of model, thinking setting and effort). The single valid reason is missing API access: a user who cannot call `claude-opus-4-7`, for example, would have that model taken out while the others stay. The instruction reads "Drop a model from this list only if the user lacks API access to it; do not trim for cost or time," and it comes from Anthropic's eval-audit-and-sweep skill.